**Q: Something puzzles me in the three-agent team trace. The lead never waits for anything, yet it knows what both helpers said. How did it hear them?**

The messages arrived attached to a tool result. In the Claude Cookbook's async multi-agent orchestration recipe (Anthropic Python SDK), agents have two custom tools: `send_message`, which posts to other agents, and `wait_for_message`, which blocks until mail arrives. After any tool call, the agent loop empties that agent's inbox in the shared hub and appends the contents to the last tool result:

```python
inbox = hub.drain(name)
if results:
    results[-1]["content"] += hub.render(inbox)
```

In the sample run on Claude Opus 4.8 (`claude-opus-4-8`), both helpers' introductions reached the lead appended to the result of its own `send_message` call. The summary was:

```
helper1: 1×send_message, 1×wait_for_message
helper2: 1×send_message, 1×wait_for_message
lead: 2×send_message
```